A recipe app's developer owns the tool server that meal-planning agents will call. She needs a way to announce which authorization server issues its tokens, and so far she has only written it in a wiki.

For workload authorization grants, which a self-hosted Claude Managed Agents deployment trades for access tokens, the MCP server publishes this as RFC 9728 metadata. It serves the metadata at the well-known address. If its `401` response gives a `resource_metadata` address, it serves the metadata there too. Neither address may redirect.

Two fields need specific values. The `resource` field is set to the URL that agents call. The `authorization_servers` field includes the authorization server's exact issuer URL. She should copy that issuer URL from the authorization server's administrator without altering it, then confirm that each address returns the metadata directly.